**Q: To let Claude reach our internal MCP server, we have to give it a public endpoint and open the firewall, correct?**

Not if you use MCP tunnels, which Anthropic listed as a research preview in its July 28, 2026 announcement. MCP tunnels connect Claude to Model Context Protocol (MCP) servers inside a private network without exposing those servers to the public internet. According to Anthropic, teams can bring internal tools to Claude with no inbound firewall rules, no public endpoints, and no IP allowlisting on the origin. The feature was one of several that Anthropic shipped in 2026 to make MCP easier to build on and deploy, and its status on that date was research preview.